**Group name or group ID in the members URL?**

*Question:* I was going to put my group's display name, something like "Finance", into the Claude API compliance URL for listing group members. That should work, right?

*Answer:* Use the ID instead. The List Compliance Group Members endpoint, `GET /v1/compliance/groups/{group_id}/members`, takes one path parameter, `group_id`. It is a string that holds the group's tagged ID, an identifier such as `rbac_group_abc123`. The value goes directly into the path between `groups/` and `/members`, not into the query string. With that example ID, the request path becomes:

```
GET /v1/compliance/groups/rbac_group_abc123/members
```

In a shell script, you can store the tagged ID in a variable such as `GROUP_ID` and write the path as `/v1/compliance/groups/$GROUP_ID/members`.